**Requirements for a model behind an "AI employee"**

Handling ambiguous tasks, making complex tool calls, communicating naturally, and keeping the reliability enterprise customers demand: an AI model had to support all four in agents before one automation company could meet its goal. That goal was an AI employee offering both maximum capability and maximum ease of use. The company was Lindy, and its Head of Engineering, Luiz Scheidegger, said in Anthropic's case study that this had always been the vision.